# Design note: protecting the file store of a self-hosted Claude Managed Agents server

**Context.** The Files API on a self-hosted Claude Managed Agents server is a preview feature that does nothing until the operator supplies a file store. Two kinds are possible: a bucket, or a directory when the servers share one host. The store holds each file's contents, and several duties for it fall to the operator.

**Backups.** A backup of the server's database leaves out file contents. The store needs its own backup, arranged by the operator.

**Encryption.** The server does not encrypt the contents that it puts in the store. Encrypting the store is also the operator's job.

**One deployment per store.** Access goes to this deployment alone. The risk is concrete: a server running on a copy of the database, such as a staging server, can delete your files. A staging deployment cloned from production therefore gets no access to the production store.

**Bucket rules on Kubernetes.** The bucket is private and dedicated, holding no other data. It carries no rule that deletes, archives, or locks objects. On AWS it is created in the account where the server's identity lives.

**Volume handling on Docker Compose.** The host needs 1 GiB of spare memory, and `compose.config.yaml` gets a directory store:

```yaml
files:
  store: {backend: directory, directory: {path: /srv/files}}
```

With this setting the files live in the stack's `files` volume. The command `docker compose down -v` removes that volume and every file in it. Since the database backup never contained those contents, restoring the database after that command would not bring them back.